The `tres-erp-rule-suggestions` skill in the TRES Finance plugin for Claude Code lists consolidation principles for designing ERP rules in Step 5. The first is "Group tags by target account, not by purpose": transaction tags that share the same account become one rule with multiple tags. The second is "Start with the most consolidated version", which means that Claude presents the minimal rule set to the user first.